A photography studio's booking assistant saves chats to a database that keeps only readable text and the calls it executed itself. Lookup records are discarded as clutter, and later requests carry only the functions used so far. Both shortcuts break the rules for continuing a conversation that uses the Claude API's tool search tool, the server-side search that loads deferred tools (marked `defer_loading: true`) on demand.

Each follow-up request to `claude-opus-5-6` must pass the assistant's content back unchanged, including the `server_tool_use` block (the search call) and the `tool_search_tool_result` block (its results). It must also send the same `tools` array: the search tool plus every deferred definition.

Storing whole turns pays off later. The API expands `tool_reference` blocks, the pointers to discovered tools, throughout the conversation history, so a `reschedule_shoot` tool found in turn two can be called in turn nine without another search.